July 24, 2027 is the earliest date on which Anthropic's legacy Opus model released on July 24, 2026 can be retired. A team scheduling a migration to Claude Opus 5.6 can plan around that floor, since retirement will not come before it. The model covered by this commitment is Claude Opus 5, whose Claude API model ID is `claude-opus-5`.